**When Claude Code asks before fetching a page**

Whether you're asked before Claude Code fetches a web page depends on the permission mode. You get a permission request in Manual and `acceptEdits` modes. In a terminal or VS Code session left at its default, no prompt appears unless the domain matches an `ask` rule, because a classifier reviews the WebFetch call instead and may stop it. That default for terminal and VS Code sessions is auto mode.